`passWord` and `password` are two spellings of the meeting password parameter in the Zoom Meeting SDK for Web, and each belongs to one view. Client View, the full-page option, expects `passWord` with a capital W in `ZoomMtg.join()`. Component View, the embeddable option, expects all-lowercase `password` in `client.join()`.

```javascript
// Client View, inside ZoomMtg.join({ ... })
passWord: 'meeting-password', // Capital W!

// Component View, inside client.join({ ... })
password: 'meeting-password',  // Lowercase!
```